Premium charges for `speed: "fast"` stopped on `claude-opus-4-6` as of June 29, 2026, and the faster speed ended with them. Because such requests returned no error, the response's `usage.speed` field was the place to confirm the speed actually used. Standard speed at standard rates was the result of removing fast mode for Claude Opus 4.6; moving to Claude Opus 4.8 was the way to continue using it.